**Q: I'm laying out folders to build the Zoom plugin's Video SDK Linux example. I figured the finished binary ends up in my build directory. Is that so, and where do the SDK files belong?**

The binary goes elsewhere: the example's CMake file writes the executable to `${CMAKE_SOURCE_DIR}/bin`. It compiles `src/main.cpp` and `src/BotDelegate.cpp`, looks for headers in `include` and `include/zoom_video_sdk`, and links from `lib/zoom_video_sdk`. Both the build and install runtime library paths (RPATH) point to that same library folder:

```cmake
set_target_properties(${PROJECT_NAME} PROPERTIES
    BUILD_RPATH "${CMAKE_SOURCE_DIR}/lib/zoom_video_sdk"
    INSTALL_RPATH "${CMAKE_SOURCE_DIR}/lib/zoom_video_sdk"
    RUNTIME_OUTPUT_DIRECTORY ${CMAKE_SOURCE_DIR}/bin
)
```